The `compaction` block returned on a Claude message thread holds a summary of the whole conversation. It is produced by threshold compaction (beta `compact-2026-01-12`) when input tokens reach the trigger. Its coverage extends to the new messages of the very request that reached the trigger, `tool_result` blocks included. A new thread started from the summary does not need those messages sent again.